**Q: So I typed my first question into the Python MCP tutorial client and it just sat there for about 20 seconds. I figured it was frozen and killed it. Is something broken?**

Probably not. The first response from the Python client in the Model Context Protocol (MCP) tutorial might take up to 30 seconds, and that is normal. During that time the server initializes, Claude processes the query, and tools are executed. Don't interrupt the process during this initial waiting period. Run the client again and give the first query the full 30 seconds. Subsequent responses are typically faster.